**A copy and a record: two descriptions of one workflow run**

Two accounts of a dynamic workflow run exist in Claude Managed Agents (beta), and they differ in kind. The workflow is what the agent writes to carry out a task in phases. The platform's account of it is brief: the `workflow_run.created` event lists the names and descriptions of the run and its phases, with names cut to 64 characters. The workflow's own text is absent from the API, and no stream or endpoint delivers it.

The fuller account comes from the agent. After the work is done and no run is open, a `user.message` can request it. In the Python SDK, which sets the `managed-agents-2026-04-01` beta header automatically:

```python
client.beta.sessions.events.send(
    session.id,
    events=[{
        "type": "user.message",
        "content": [{
            "type": "text",
            "text": "Print the workflow that you started the run with, word for word, in one code block. Do not start another run.",
        }],
    }],
)
```

This message starts a paid turn in the session.

What comes back is rewritten by the agent from its own context. Nothing is fetched from storage, so the reply is the agent's copy and should be described that way to anyone who relies on it. The short account serves as the test of the long one: the phase names in the printout are compared with those in that run's `workflow_run.created`. Because of the 64-character cut, a name longer than that appears in the event only in shortened form, which is expected. Names that truly differ mean that the run's workflow has not been obtained.